`Handlers` is the client setting in the Anthropic C# SDK where middleware is registered, and you set it at the time you create the client. It matters for logging, because the SDK ships without any logging option. To record the requests that go to the Claude API, you write your own middleware with `Handler.Create()` and place it in `Handlers`.